**PowerShell tool environment variables in Claude Code**

`CLAUDE_CODE_POWERSHELL_RESPECT_EXECUTION_POLICY` and `CLAUDE_CODE_USE_POWERSHELL_TOOL` are the opt-outs for two PowerShell tool changes in Claude Code 2.1.143 (May 15, 2026). Setting the first to `1` opts out of the tool passing `-ExecutionPolicy Bypass`, which it began doing in that release. Setting the second to `0` opts out of the tool itself, which became enabled by default on Windows for Bedrock, Vertex and Foundry users.

```
CLAUDE_CODE_POWERSHELL_RESPECT_EXECUTION_POLICY=1
CLAUDE_CODE_USE_POWERSHELL_TOOL=0
```